**Making effort explicit in an existing integration**

A team refactoring its Claude API client may prefer every route to state its effort level rather than rely on an implicit setting. For routes that had omitted effort, the worry is a prompt cache miss once the field appears. There is none as long as the value chosen equals that model's default, since an explicit default in `output_config.effort` counts as the same thing as omitting it. Choosing a different level is a real top-level change and invalidates the messages cache.